A faulty Microsoft Entra broker can go unnoticed in Claude Desktop on 3P if the sign-in moves to the browser instead. For that reason, an administrator rolling out brokered sign-in for an LLM gateway or Amazon Bedrock should first try it while the fallback is still off. After that test comes the decision to add `"browserFallback": true` to the `inferenceGatewayOidc` or `inferenceIdpOidc` object, which takes effect in version 19.28495.1 and later.